Owen, a systems administrator at a nonprofit on Claude Enterprise, has exactly one connector to reopen to staff requests. Writing a program for it seems excessive, and he would like a single terminal command.

A curl call to the Delete Connector Request Block endpoint does it. The endpoint, part of the beta Connectors API for Claude Enterprise organizations, removes the block that keeps members from asking for one directory connector:

```bash
curl https://api.anthropic.com/v1/organizations/connector_request_blocks/$DIRECTORY_CONNECTOR_ID \
    -X DELETE \
    -H 'anthropic-version: 2026-10-21' \
    -H 'anthropic-beta: ce-connectors-2026-09-16' \
    -H "Authorization: Bearer $ANTHROPIC_API_KEY"
```

Owen sets `DIRECTORY_CONNECTOR_ID` to the connector's directory ID, which is prefixed `mcpd_`. He sets `ANTHROPIC_API_KEY` to an Admin API key with the `write:connector_requests` scope. The `anthropic-beta` line has to stay, since a request without it returns `404`. After a successful call, members can ask for the connector again, though it is not enabled.